**Q: If I peek at a busy session in Claude Code's agent view and send a slash command as my reply, does it run now or later?**

It depends on the command and your version. A peek reply is a message that you send while checking on a background session from agent view (research preview) instead of attaching to the full conversation.

Claude Code v2.1.287 made a command sent as a peek reply run when the session's current turn ends. That included commands that run as soon as you type them at a session's own prompt. The exception was a reply that is exactly `/stop`, which stops the session at once.

Claude Code v2.1.290 added four more exceptions: `/model`, `/effort`, `/rename`, and `/usage` sent as a peek reply to a working session run right away.